The `update` method under `client.beta.agents` in the Ruby SDK expects three things: the agent's ID as the positional argument, the agent's `version:`, and the fields to change. When the call changes the Claude Managed Agents agent, a new version is created, and `updated_agent.version` reports its number. The system prompt keyword keeps its trailing underscore here too, as `system_:`.

```ruby
updated_agent = client.beta.agents.update(
  agent.id,
  version: agent.version,
  system_: "You are a helpful coding agent. Always write tests."
)
puts "New version: #{updated_agent.version}"
```